Three weeks into a help desk job at a scheduling software company, Priya has a ticket she cannot solve. A clinic's saved appointments are disappearing, and she lacks access to the system that would show why. She wonders whether that justifies passing it up.

The customer-escalation skill in Anthropic's customer-support plugin (in the anthropics/knowledge-work-plugins repository) sorts the reasons to escalate into six categories: Technical, Complexity, Impact, Business, Time and Pattern. Priya's ticket matches the first two.

Technical triggers are a confirmed bug that needs a code fix, a needed infrastructure investigation, or data corruption or loss. Vanishing appointments look like data loss. Complexity triggers are an issue beyond support's ability to diagnose, one that requires access support doesn't have, or one that involves a custom implementation. Her missing access qualifies. She can start the escalation brief with:

```
/customer-escalation <issue description> [customer name or account]
```